**Getting `Input tag 'adaptive' found` (400) from Claude Code via our gateway. Is there an env var that fixes this for any model?**

Not for every model. A `400` that names `thinking` or `adaptive` means the model build upstream of your LLM gateway doesn't accept adaptive reasoning. Claude Code requests adaptive reasoning for Claude Opus 4.6, Claude Sonnet 4.6, Claude Haiku 5.5, Claude Fable 5, and later models.

The general fix is to upgrade the gateway's upstream. If you are on Claude Opus 4.6 or Claude Sonnet 4.6, you can set this variable instead:

```bash
export CLAUDE_CODE_DISABLE_ADAPTIVE_THINKING=1
```

For Claude Haiku 5.5, Claude Fable 5 and later models, ask the gateway team for the upstream upgrade.